Crunchbase MCP, Crunchbase's Claude marketplace listing, offers forecasts of a company's likely next move, and Crunchbase says every one of those predictions carries a confidence tier. According to the company, the tier lets a user rank an entire market by likelihood rather than read company profiles one at a time. Crunchbase states that the feature is powered by 15M+ predictions, which are refreshed weekly.